Most developers at Chiara's company use only Claude Code, but six of them also build an internal product that calls the Claude API through Claude Console. With the move to Claude Enterprise approaching, those six fear that they will have to choose one organization and lose the other.

They don't have to choose. Users can belong to a Claude Console organization and a Claude Enterprise organization simultaneously. As an optional step in SCIM provisioning (the directory sync from the company's identity provider, or IdP), the identity team keeps the IdP group of anyone who should retain Console API access mapped to the Console organization. The six are also mapped to the Enterprise organization. When they run `/login` in Claude Code, they choose the Claude Enterprise organization rather than the Console one.